**Code review: a TypeScript service moving to Claude Models on Google Cloud (Anthropic managed)**

A pull request switches a TypeScript service from the Claude API to Claude Models on Google Cloud (Anthropic managed), the same Anthropic-operated API accessed through a Google Cloud project. It adds one dependency and one client.

```bash
npm install @anthropic-ai/google-cloud-sdk
```

```typescript
import { AnthropicGoogleCloud } from "@anthropic-ai/google-cloud-sdk";

const client = new AnthropicGoogleCloud();
```

**On the package and class.** Both are right for this platform. The `GoogleCloud` in the class name marks it as the Anthropic-managed client. `AnthropicVertex` would have been the wrong choice, since it serves Vertex AI, which Google operates. The client is in beta, so keep the package on its latest release.

**On the untouched call sites.** The author left every `client.messages.create(...)` call as it was, and that is correct. Once constructed, `AnthropicGoogleCloud` is called like the standard Anthropic client. The platform shares its request bodies, streaming, responses, and `anthropic-version` and `anthropic-beta` headers with the Claude API. The URL differs, and the client builds it, so no endpoint should be written by hand. One follow-up remains: check each feature the service uses, including anything under `client.beta.sessions.*`, against this platform's feature limits.

**On the description.** The pull request says that an Anthropic API key still authenticates the calls. Please correct it. This platform authenticates with Google credentials, controls access with Google Cloud IAM, and bills through Google Cloud Marketplace.

**On access.** The deployment notes list Google's Vertex AI roles. The IAM roles for this platform are `roles/claude.admin`, `roles/claude.user` and `roles/claude.viewer`, and the notes should refer to those.